**Why do background task notifications say no human input occurred?**

*In Claude Code, the notifications from background tasks now carry wording about there having been no human input. It seems odd to announce that. What is it for?*

It's a guard against fake approvals. Claude Code 2.1.205, released July 8, 2026, changed background task notifications so that they explicitly state no human input has occurred. The purpose was to prevent fabricated in-transcript approvals from being acted on, that is, text in the transcript that looks like you approved something when you never did. Spelling out that no person has provided input keeps such text from being treated as your consent. You'll see the wording on version 2.1.205 and later.